Redrawing is how Claude responds when a user disagrees with a boundary on its literature map, the inline diagram of papers clustered by argument. The user says where the line should go, and the correction reshapes the map. An example prompt: "I think the Williamson paper belongs between the analytics and critical camps, not inside analytics. Redraw with it as a bridge and show me what changes about the tension lines."